**Lesson 19: "Use AI to model decisions, not to decide"**

"Use AI to model decisions, not to decide" is lesson 19 of AI Fluency for Scientists (beta) on Claude Academy, and it takes 5 minutes. The lesson teaches that when you face a choice, you should use AI to model the decision rather than make it. Doing so puts the AI to work while you remain in control of the decision.